**The `sub` claim of a workload authorization grant**

`sub` identifies the agent in a Claude Managed Agents workload authorization grant, the short-lived JWT that Anthropic sends to an OAuth authorization server. Anthropic sets it and builds it from two other claims, `tenant` (the ID ending the customer's issuer URL) and `agent_id`:

```json
{
  "sub": "wimse://identity.anthropic.com/issuers/iss_abcdefghijklmnopqrstuv/agent/agent_011CYm1BLqPXpQRk5khsSXrs"
}
```

Workload authorization grants are in beta and available by request.